# Timeline of a Claude Code VS Code session with Chrome enabled by default

This timeline follows one session in the Claude Code VS Code extension, with the Claude in Chrome browser extension installed and the **Enabled by default** switch on (reached by typing `/chrome` in the prompt box).

**At start.** The session connects to the browser right away, provided Claude Code is v2.1.287 or later. Claude can therefore use Chrome before you type `@browser`. The price is context: browser tools and their instructions remain loaded. If consumption climbs, switch the setting off and type `@browser` only when a task calls for it, or use `--chrome` in the CLI.

**During work.** Requests for permission arrive as cards in the chat panel. Because this session connected at start, Manual and Accept edits modes ask before most browser actions on a site you haven't allowed. Auto and Bypass permissions modes let Claude Code run most of them unprompted.

**On `/clear`.** Claude's tabs, and any others in the tab group the extension made for them, are tied to the session. Clearing a local session closes those that are still tied to it, loaded pages included. Two things prevent a close. An agent of the session that is still running on your machine, such as a background subagent, keeps your pages open. An existing tab that you picked from the `@browser:` list stays open on Claude Code v2.1.347 or later.

**On exit or a switch.** Leaving Claude Code, or moving to another session with a command like `/resume`, is gentler. The session's tabs close only when every one of them is an empty new tab, so a single loaded page keeps them open.